Covered Models, which require 30-day data retention, can be used under Anthropic's Business Associate Agreement (BAA) in both Claude Code (local mode) and Claude Cowork (local mode). The organization must be on a HIPAA-ready Claude Enterprise plan and have the HIPAA configuration applied to the two products. Local mode means the session runs on a member's own computer. One exception applies: Claude Code can't use Covered Models while the organization has zero data retention (ZDR) for Claude Code, unless Anthropic has expressly authorized it.